**We just merged a fix to our approvals policy, and my open PR still shows the old result. How do I make Claude Approvals look again?**

Post this comment on the open pull request:

```
@claude approvals rerun
```

That tells Claude Approvals to evaluate the pull request now. It's useful after a change to `.claude/approvals.yml` has merged, because pull requests that were already open only receive the new rules at their next evaluation.

If the result still reflects the old policy, keep in mind that Approvals can read the earlier copy of the file for a few minutes after the merge.